A one-turn reminder that has stopped rendering for Claude is still part of the conversation history, so every later Messages API request must resend it with its bytes unchanged. Such a reminder holds text and nothing else: no `tool_addition` or `tool_removal` blocks, no `output_config`, no `cache_control`. Tool changes and `output_config` go in a separate `role: "system"` message without `clear_at`. These rules belong to turn-scoped system messages, marked `clear_at: "next_user_message"` and enabled on supporting models with the beta header value `mid-conversation-system-clear-at-2026-08-21`.